Field technicians chat with Tomasz's assistant about a long turbine maintenance manual, and their conversations keep growing. He wants each new question read quickly without trimming older messages by hand.

Incremental prompt caching in the Claude API fits this job. He marks the manual's system block with `cache_control` and moves a second marker, called a cache breakpoint, to the newest user message on every turn. In the Claude Cookbook's multi-turn example (August 14, 2024, `claude-sonnet-4-5`), adjusting the breakpoint this way kept nearly 100% of input tokens cached after the first turn. Turns 2 to 4 reported 100.0%, and the next user message was read nearly instantly. The first turn only created the cache.

In Python, he keeps stored history unmarked and adds the marker when building each request's `messages`:

```python
messages = history + [
    {
        "role": "user",
        "content": [{"type": "text", "text": question, "cache_control": {"type": "ephemeral"}}],
    }
]
```